Node.js 20 or later is required by `@anthropic-ai/sdk` v1, the Anthropic TypeScript SDK. For that reason, anyone who wants to run Anthropic's Claude Financial Data Analyst quickstart, which is built on that SDK, must have Node.js 20+ installed first. Besides the runtime, the quickstart lists one more prerequisite: a Claude API key for connecting the app to Claude.